**Block-level `cache_control`: position decides its effect on a thread**

A block-level `cache_control` breakpoint behaves according to where it sits in a message thread, the Claude API beta for server-held conversations. Sent on the create request and placed on `tools`, on `system`, or on a message block other than the final one, it keeps working on every later turn. Placed on the last block of a request's `messages`, it writes the cache on that request. Caching each new turn therefore takes a breakpoint on every request. A request that has none might still read part of the conversation from the cache.